A lawyer for a regional food producer needs authority on a narrow contract point, and the research database she connected returns almost nothing. She expects Claude to find something elsewhere and keep going.

Under the "no silent supplement" rule of the `/demand-draft` skill in Anthropic's litigation-legal plugin (claude-for-legal GitHub repository), Claude is told to report what was found and stop when the configured legal research tool returns few or no results. It must not fill the gap from web search or model knowledge without asking. It offers four options:

1. Broaden the search query.
2. Try a different research tool.
3. Search the web, with results tagged `[web search — verify]` and checked against a primary source before relying on them.
4. Leave the `[CITE:___]` placeholder and stop.

The choice is hers, because a lawyer decides whether to accept lower-confidence sources, and the skill does not decide for them.